"Where is my dictionary?" asks a volunteer coding a hiking-trail conditions board in Python. He sent a raw JSON schema through structured outputs, the Claude API feature that makes the response follow a schema, and expected a dict straight from the call.

With the Python SDK's `client.messages.create()`, the JSON comes back as text in a content block, and parsing it is the developer's job. Find the first block whose `type` is `"text"`, then hand its text to `json.loads()`:

```python
import json
import anthropic

client = anthropic.Anthropic()
response = client.messages.create(
    model="claude-opus-5-6",
    max_tokens=1024,
    messages=[{"role": "user", "content": "Ridge Loop is closed, bridge washed out."}],
    output_config={
        "format": {
            "type": "json_schema",
            "schema": {
                "type": "object",
                "properties": {"trail": {"type": "string"}, "open": {"type": "boolean"}},
                "required": ["trail", "open"],
                "additionalProperties": False,
            },
        }
    },
)
text = next(block.text for block in response.content if block.type == "text")
report = json.loads(text)
```

`report` is now an ordinary Python dict with the keys `trail` and `open`.